The Anthropic Software Directory Terms include a branding license. Submitting Software (for example an MCP server, Skill folder, plugin, or app) grants Anthropic a non-exclusive, royalty-free, worldwide license to display the submitter's name, trademarks, logos, and other branding materials associated with the Software in Directories, which are Anthropic's directories, repositories, surfaces, and similar offerings. The stated purpose is to identify and promote the Software, the Directories, and the Anthropic Services to Anthropic's users and the public.